If Claude Sonnet 5.6 at $2 / $10 per million input / output tokens is more than a high-volume workload can spend, the current lineup has a cheaper and quicker option, priced from $0.10 / $0.50 and rated Fastest. It brings two differences. Its reliable knowledge cutoff falls in June 2026, four months before Sonnet 5.6's October 2026, and its thinking mode reads Adaptive where Sonnet 5.6's reads Adaptive (always on). The option is Claude Haiku 5.5.